When all Claude Compliance API calls for sessions on users' machines (local sessions) return 404 at once, including the call that lists them, the endpoints may be unavailable to the parent organization. The session ID plays no part in this response, and it can be temporary. A worker that drops IDs on a 404 should make an exception and hold on to them when the message reads:

```text
Local sessions are not available.
```